While tidying a LiteLLM `config.yaml`, a junior operations engineer named Felix proposes deleting a line that looks redundant. The file already names the company's Microsoft Entra tenant in two other places, he reasons, so the entry holding the client ID seems to add nothing.

The line is required for Claude Desktop gateway single sign-on, in which the app sends a per-user token that the gateway validates. `JWT_AUDIENCE` holds the client ID of the application registered for Claude Desktop:

```yaml
environment_variables:
  JWT_PUBLIC_KEY_URL: https://login.microsoftonline.com/YOUR_TENANT_ID/discovery/v2.0/keys
  JWT_AUDIENCE: YOUR_CLIENT_ID
  JWT_ISSUER: https://login.microsoftonline.com/YOUR_TENANT_ID/v2.0
```

If Felix removes `JWT_AUDIENCE`, the gateway accepts tokens issued to any application in the tenant, not just the one registered for Claude Desktop. His reviewer rejects the change and confirms that the value equals the Application (client) ID shown on the registration's overview page in Entra ID.